# Decision guide: three ways to make Claude Code deny instead of ask

Claude Code can refuse tool calls that would otherwise wait on a permission prompt. Which mechanism fits depends on how long the behavior should last and which permission mode you want underneath it.

**You need it for one non-interactive run.** Add `--permission-prompts none` to a `-p` command:

```bash
claude -p "Summarize the failing tests" --permission-prompts none
```

**You want denial to be the permission mode itself.** Choose `dontAsk`, either as the value of `permissions.defaultMode` or through the `--permission-mode` flag, which outranks that setting for one session (as does `--dangerously-skip-permissions` for `bypassPermissions`). In `dontAsk`, every call that would prompt is auto-denied, though an installed mod can still approve some. Pre-approved tools, actions that need no approval, and file reads within your working directories go ahead, apart from reads from network paths.

**You want to keep another mode, such as `auto`, and never stall.** Set `permissions.denyInsteadOfPrompting` to `true` in user settings, managed settings, or `--settings`. It requires v2.1.319 or later and is unset by default. Claude Code denies the call that would have prompted and the turn continues. Calls approved by an allow rule, your permission mode, or auto mode's classifier still run, and a `PermissionRequest` hook can allow most of the rest. The key applies across `-p` runs, interactive terminals, the VS Code extension, the Desktop app's local and SSH sessions, subagents, and agent teams.

**Be careful combining that key with plan mode.** Claude Code omits the `AskUserQuestion`, `EnterPlanMode`, and `ExitPlanMode` tools while it is on, so a session in plan mode can't exit by itself. Only a teammate in an agent team retains the two plan tools.